During an on-call shift, Ingrid needs to check one trusted identity provider's settings from a bare terminal, with no time to write a program. She has the provider's ID and curl.

The Claude API's beta Get Federation Issuer endpoint can be called directly. It returns a federation issuer, an external OIDC identity provider registered with the organization:

```bash
curl https://api.anthropic.com/v1/organizations/federation_issuers/$FEDERATION_ISSUER_ID \
    -H 'anthropic-version: 2026-10-21' \
    -H "Authorization: Bearer $ANTHROPIC_API_KEY"
```

Ingrid sets `FEDERATION_ISSUER_ID` to the `fdis_...` ID. The variable name `ANTHROPIC_API_KEY` can mislead: the bearer value has to be an OAuth access token with the `org:admin` scope, and an Admin API key is not accepted. She gets such a token from `ant auth login --scope org:admin` or from a workload identity federation rule. A successful call answers with status 200 and a JSON `BetaFederationIssuer` object.